**What if the lead really needs a subagent's answer before it can continue?**

*My Claude Fable 5.1 coding agent now starts subagents without blocking. Sometimes the next step depends on one of those results, though. How does it pause?*

Give it a dedicated tool for waiting. Alongside the tool that starts a subagent and returns at once, define a second, distinct tool that the lead agent (the delegating Claude Fable 5.1 instance) can call to wait for a subagent's result. With starting and waiting split across two tools, waiting becomes the model's choice instead of something your harness imposes on every delegation. The lead can call the wait tool when it needs the result and otherwise keep working.